**Minimum Claude Code version for usage analytics?**

Version 2.0.28. That release is the first Claude Code version to support Claude Code usage analytics, the dashboard that tracks productivity metrics and adoption patterns across an organization. It is available on Team and Enterprise plans and in the Claude Console, but not on individual Pro, Max or Ultra plans at this time.

The version matters when someone fails to appear in your reports. In that case, have the user move to the most recent Claude Code version, not just to 2.0.28. A manual update is one command:

```
claude update
```